Two asset tools and ten builder tools appear in the tool list of one Hyperliquid data plugin for Claude:

```
list_asset
list_assets
builder_cohorts
builder_fills
builder_journey
builder_leaderboard
builder_lifecycle
builder_orders
builder_overlap
builder_profile
builder_retention
builder_traders
```

The singular `list_asset` and the plural `list_assets` are separate tools. The plugin that offers them is Coinversa Pulse, found in the Claude marketplace, and its listing says every tool it provides is read-only.